**Where can Managed Agents run today? Also, is there any model I could pick that gets the Console builder out of beta?**

Claude Managed Agents is supported on two platforms: the Claude API and Claude Platform on AWS. Its status is beta on each of them, so choosing one over the other doesn't change that.

As for models, no choice takes you out of beta. The Claude Console agent builder, the visual interface for creating, configuring and testing agents, is in beta on every model. An agent on `claude-opus-4-6` and one on `claude-sonnet-5-6` are both built under the same beta status. The required beta header for Managed Agents is `managed-agents-2026-04-01`.